Every task still passed after a merge, and a platform engineer at a meal-delivery startup was ready to call it clean.

Anthropic's single-agent-loop skill (single-agent-loop-kit) has Claude read routes as well as scores after every change, because a task can keep passing while going through an extra agent. A route is the path of agents a task takes. Claude looks at "Paths that changed" in the `compare.py` output, passing `--exclude` for the main agent and for the agent being removed, whose route is meant to move. What remains is unintended, and Claude opens those tasks' traces.

A moved route is reported with its cost in model calls and tokens, and whether the unchanged system does the same from rep to rep. If "Paths that changed" is missing because the rows do not record which agents ran, Claude says routes were not checked.